**Are passwords and credit card details masked from Claude if I type them into the cloud browser?**

Anthropic attempts to mask them, but you shouldn't treat that as a guarantee. In Claude's cloud browser, a beta browser running on Anthropic's servers for Pro, Max, and Ultra plans, Claude can see what you enter when you take control. Four kinds of sensitive input are meant to be hidden from it: passwords, card numbers, card security codes, and one-time codes.

Whether the hiding succeeds depends on how the particular website is built. A one-time code, for example, can be hidden only when the site marks its field as a one-time code field. Since the outcome varies from site to site, don't rely on the masking.